A filter driver is a shell command defined in git config, and Git LFS uses one. Claude Code skips any filter driver defined in the repository's own config when it creates a worktree, whether it belongs to LFS or another tool. The reason is that anything with write access to the repository, Claude included, could have placed the command there. Before v2.1.247, Claude Code ran these drivers during worktree creation.